**Design note: running a latency project for a Claude app in two phases**

*Goal.* Cut the latency of a Claude-powered app, measured on a fixed eval.

*Phase one: search.* We measure model, `effort` and thinking jointly, then test other changes in combination on the best configurations found. The standard hill-climb, which makes a single change per round, cannot do this kind of combined testing.

*Phase two: climb.* After the model and effort are fixed, the single-change loop takes over for prompt-text edits. We also rely on that loop for its saved state.

*Runner settings.* Every timed run holds concurrency at one fixed level and does not max it out. The runner scaffold's `latency_s` field excludes failed attempts and the waits between retries. Retries might be part of our slow tail, so we record both apart from that field.

*Schedule.* The duration of a pass comes from timing one real run end-to-end and scaling it to the plan. We do not accept an estimated duration.

*If spend becomes a concern.* The options are to cut rounds, cut reps, switch to a cheaper judge model where a model does the grading, or trim the set. Trimming keeps the top K cases ranked by how much they varied across reps in the baseline run, and ends with a full-set run of baseline and winner as confirmation.